Going line by line through her university lab's `managed-settings.json`, Adaeze finds a new home in the Enterprise Admin Console for most Claude Code settings. Three are left over: `requiredMinimumVersion`, `cleanupPeriodDays`, and `allowedProviders`. She considers pasting them into the JSON on the console's **Claude Code** page.

Pasting won't work. The console has no place for these three settings, and Claude Code also ignores anything else that isn't on the JSON's list of settings it applies. All three need managed settings on the computer.

Adaeze has two choices. If the lab can do without them, she removes the old file as planned. If even one is essential, she keeps managed settings on the computers beside the console. She should also compare her remaining keys with the JSON's list before removing anything.